**Mid-conversation tool changes: rules for async calls**

Mid-conversation tool changes, made with `tool_addition` and `tool_removal` blocks on the Claude Messages API, are supported with async tools under three rules:

- A custom tool defined by a `tool_addition` block can have async calls.
- After a `tool_removal` block withdraws a tool, its call still accepts late results, the results sent after a first `"running"` answer.
- When a request contains a running result or a late result, the wait tool has to be available after the last message. Otherwise the API returns a 400 error.